**Q: Our set is way too big for a sample to feel sufficient. Can a model review each task, and will Claude just start spending my money on that?**

Tier 3 of the eval-audit-and-sweep skill, from Anthropic's anthropics/cwc-workshops repository, covers sets beyond a few hundred items. It runs one isolated model call per task with a tight audit prompt, collects a structured verdict from each and aggregates them, automating the approach behind re-annotation efforts such as MMLU-Redux and SWE-bench Verified. The skill tells Claude to ask first, because the budget is the user's: "I can run a per-task auditor over all N tasks, estimated cost ~$X. Want me to?" The cost is roughly N cheap-model calls, usually small next to the eval's own inference cost. Afterwards Claude clusters by flag type and surfaces top issues with example task IDs.